`voyage-law-2`, `voyage-code-4`, and `voyage-finance-2` are Voyage AI's domain-specific embedding models, each meant for one kind of content. An embedding model turns text into a numeric vector so that semantic similarity can be measured. `voyage-law-2` serves legal tasks, `voyage-code-4` serves code retrieval and agentic coding, and `voyage-finance-2` serves finance-related tasks. Voyage AI, a third-party provider, supplies them; Anthropic has no embedding model of its own.